# Maintenance note: editing the config files of a running Claude Enterprise MCP tunnel

Anyone who edits a proxy or client setting in a Docker Compose MCP tunnel needs to know which file feeds which container, and which Compose values relate to it.

| | `mcp-proxy` | `tunnel-client` |
| --- | --- | --- |
| Host file | `./config/mcp-proxy.yaml` | `./config/tunnel-client.yaml` |
| Path in container | `/etc/mcp-gateway/config.yaml` | `/etc/tunnel-client/config.yaml` |
| Other mounted files | `./data/tls.crt`, `./data/tls.key` | `./data/connect-token` |
| Timeout in config | `shutdown_timeout: 30s` | `drain_timeout: 60s` |
| `stop_grace_period` | `35s` | `70s` |
| Restart policy | `unless-stopped` | `unless-stopped` |

The container paths match the start commands. The proxy is launched with `["-config=/etc/mcp-gateway/config.yaml", "-tunnel-domain=${TUNNEL_DOMAIN:?}"]`. The client is launched with `["connect", "--config=/etc/tunnel-client/config.yaml"]` and also has `TUNNEL_ID` in its environment.

**When a timeout changes.** In the reference files, each grace period exceeds the timeout in the matching config. After editing `shutdown_timeout` or `drain_timeout`, compare the new value with that service's `stop_grace_period`.

**When the proxy restarts.** Expect the client to restart too. Compose also stops the client ahead of the proxy. Both behaviors come from this setting on `tunnel-client`:

```yaml
depends_on:
  mcp-proxy: {condition: service_started, restart: true}
```

**When a mount looks tempting to widen.** Every file in the table is an individual bind mount marked `read_only: true` with `create_host_path: false`. The proxy's list stops at its config, certificate and key, which keeps the certificate authority (CA) key and the connect token out of its reach.